To send an iOS or Android user straight to the screen for starting a new session, use a link that opens the new-session page of the Claude mobile app. Claude Code's terminal deep links, which begin with `claude-cli://open`, serve a different purpose: their handler is registered on macOS, Linux, and Windows, and they start Claude Code in a terminal. On mobile, the destination is the Claude app itself.